# How to set up the Service, certificates, and Secrets for a self-hosted Agent Proxy pod

These steps prepare Kubernetes for Claude Code's self-hosted Agent Proxy (public beta), which runners and their sessions connect through.

**1. Create the namespace and Service.** The example layout uses a dedicated `agent-proxy` namespace, a ServiceAccount with `automountServiceAccountToken: false`, and a `ClusterIP` Service on port 8443. That Service suits runners in the same cluster. Runners elsewhere need an internal load balancer instead. Create the Service first if its IP address goes in the listener certificate or the runners' hosts entries, and keep it afterward, since a new Service can get a new address.

**2. Make the certificates.** On a machine you trust, run the proxy's certificate authority (CA) script as yourself. Point `DEST` at a new folder in your home directory and set `OWNER` to your account.

**3. Check the cluster.** Before any key goes into a Secret, confirm that nothing besides the cluster's controllers and administrators can read the proxy's secrets or change the proxy.

**4. Store the files.** From the `DEST` folder, with `<context>` replaced by your cluster's context, run:

```bash
kubectl --context '<context>' -n agent-proxy create secret generic agent-proxy-ca --from-file=interception-ca.pem
kubectl --context '<context>' -n agent-proxy create secret generic agent-proxy-tls --from-file=tls.crt --from-file=tls.key
```

The Agent Proxy key needs a third Secret of its own. With the key, the interception CA, and the TLS files kept apart, each can be replaced without reading the others. Let the proxy's user read them through file mode or the pod's group, a group that no other workload or container in the pod shares.

**5. Clean up.** Once both Secrets exist, delete the local private keys, `interception-ca.pem` and `tls.key`. Keep the `.crt` files.